**Is this attestation payload truncated?**

*I expected five extra fields, but the sample I saw has three. Did something get cut off?*

Nothing is missing. This `org_security_control_attestation_updated` activity from the Compliance API's Activity Feed is complete:

```json
{
  "id": "activity_01Hq7ZtYc4Vb2NmKx8RsPd3W",
  "type": "org_security_control_attestation_updated",
  "created_at": "2026-10-20T15:04:00.220114Z",
  "organization_id": "org_01JuY4bkwkH1x4PodBJaWmh2",
  "organization_uuid": "91012d09-e48b-438e-a489-1bebfd8fa6f9",
  "actor": {
    "type": "user_actor",
    "email_address": "priya@example.com",
    "user_id": "user_01WxYzAbCdEfGhJkMnPqRsTu",
    "ip_address": "192.0.2.34",
    "user_agent": "Mozilla/5.0..."
  },
  "control": "directory_sync_enabled",
  "action": "attested",
  "status": "accepted_risk"
}
```

A person, shown as a `user_actor` with `email_address`, `user_id`, `ip_address`, and `user_agent`, recorded Accepted risk for the `directory_sync_enabled` control on the Security posture page. There is no `previous_status` key because `action` is `attested`. There is no `review_date` key either, which is what a save with no end date looks like.